**We keep staging and production in separate Claude workspaces. The new key is only for the staging test suite. What goes in the Scope field?**

Pick the staging workspace. In the Claude Console's **Create key** dialog, **Scope** sets the workspace that a Developer API key works in, and a key that serves one workspace should simply be scoped to that one.

**Organization** is the choice for a key that needs several workspaces, for example a tool that has to call Claude in both staging and production. It brings an extra duty: each Claude API request made with such a key must name its workspace in the `anthropic-workspace-id` header.